**Can the assistant turn down a bad rollout?**

Error rates climb shortly after Wen, a mobile developer, widens a new feature to more users. Claude is investigating in the incident channel, and Wen wonders whether it will dial the feature back on its own.

Under Anthropic's On-Call Kit (anthropics/oncall-kit), it will not. The kit's `STACK.md` template binds a capability called `flags` to the team's feature-flag tool, and that binding is read-only like all the others. It has two uses. Flag changes are timeline events for triage, so Wen's rollout can be lined up against the errors. Ramp-downs are proposed as plans, and humans execute them. The template's example probe result for `flags` notes that writes were not tested because none are permitted.

If a ramp-down is proposed, Wen or a teammate has to make the change.